`my.quickdesign.io/mcp/authorize` is the page that claude.ai opens in a popup after a user clicks Add on the QuickDesign custom connector. It shows the OAuth consent screen. A user who is not already logged in signs in to QuickDesign with their normal email/password or a magic link. Once they click Allow, claude.ai gets a token in the background and the connector goes green.